Before grading a batch of essays, an exam-prep service checks that the school is linked, sees that it is, and then sends hundreds of requests with no handling for billing failures. The developer assumes the first check covers the whole batch.

It doesn't. In linked billing, part of the Claude Platform OAuth beta, `connection_status.type` from `GET /v1/user_profiles/{id}` reads `connected` when a connection to the app is active. That status is no promise that a given request will bill the customer.

Error handling therefore belongs on each call. For every request that bills a customer, the service must handle the `403` codes and the two `402` billing errors. In practice, the developer moves that logic inside the grading loop, so each essay's request is checked individually even after a `connected` result.